A volunteer treasurer for a youth soccer club has just asked Claude out loud to update the club's spreadsheet of fees. She wonders how she will learn what came of the request, and where the updated file will turn up.

Both answers stay inside the conversation she is already having. When a user gives Claude a task in voice mode, the feature for speaking with Claude in a chat, Claude tells the user about the results during the conversation. The user then opens the finished work in the same chat. The treasurer can keep talking while Claude works, hear about the results as part of that conversation, and open the updated spreadsheet in the chat where she made her request. Anthropic's changelog described this on December 11, 2026, as part of the beta for giving Claude tasks in voice mode.